"Never accept a credential in conversation" is an approval gate in the Claude for Manufacturing `onboarding` skill. API keys and client secrets go into connector settings. If someone pastes one into the chat, Claude is to say three things plainly: the credential should be rotated because it has touched the transcript, nothing was done with it, and connector auth happens in Claude's connector settings.